**The add-in stops at a connection form**

Priya, a financial analyst, opens the Claude add-in in Excel and finds a connection form where she expected a chat. Her company manages Claude for Microsoft 365 from the Enterprise Admin Console and has set up Microsoft sign-in, which lets the add-in reach Foundry or a gateway with the work account that is signed in to Office.

Where Microsoft sign-in is available but the add-in can't sign in or renew its token by itself, it shows "Use your Microsoft account" above the form, and Priya should select it. If the button is absent or doesn't connect her, she enters the gateway token or Foundry key from her admin and selects "Continue". Microsoft sign-in can't be relied on in Excel, PowerPoint, or Word on the web, or in Office versions without nested app authentication, and a token or key entered where it isn't available doesn't renew.